**Design note: editing tool results in the Ruby tool runner**

*Problem.* A service built on the Claude Ruby SDK uses the beta tool runner, the helper that executes tools and manages conversation state. Its search tool returns sizable document results. We want them covered by prompt caching on later API calls, which is the case where `cache_control` on a tool result is especially worthwhile.

*Constraint.* The Ruby runner has no hook that hands tool results to the caller. It appends them by itself.

*Opening.* When `runner.next_message` returns, the results of that turn are the final element of `runner.params[:messages]`, and the next request has not yet carried them to Claude. Edits made at that moment are included.

*Design.* Drive the runner one message at a time. `SearchDocuments` is our tool class.

```ruby
client = Anthropic::Client.new
runner = client.beta.messages.tool_runner(
  model: Anthropic::Model::CLAUDE_OPUS_5_6,
  max_tokens: 1024,
  tools: [SearchDocuments.new],
  messages: [{role: "user", content: "Search for information about the climate of San Francisco"}]
)

loop do
  message = runner.next_message
  break unless message

  last = runner.params[:messages].last
  if last && last[:role] == :user && last[:content].is_a?(Array)
    last[:content].each do |block|
      block[:cache_control] = {type: "ephemeral"} if block[:type] == :tool_result
    end
  end

  puts message.content
  break if message.stop_reason != :tool_use
end
```

*Guards.* The code confirms that the entry has the `:user` role and Array content before iterating, and it marks only blocks of type `:tool_result`. The comparisons use symbols.

*Exits.* The loop stops if `next_message` returns nil, or once a message's `stop_reason` is something other than `:tool_use`.